A support agent calls its ticket lookup, customer lookup and reply tools constantly, while a hundred other tools run only now and then. Those three belong among the 3–5 most used tools that load from the start. One of them can also hold the `cache_control` breakpoint for prompt caching, which has to sit on a tool that isn't deferred. Placing the breakpoint on one of the rarely used tools marked `defer_loading: true` would get the request rejected with status 400. This layout follows the guidance for the Claude API tool search tool.